**Rogo: a finance research platform on the Claude Marketplace**

Rogo is a finance research platform that runs on Claude, Anthropic's AI model, and appears as a listing on the Claude Marketplace. The listing describes Rogo as a thought partner built specifically for finance and available via Claude, and it opens with the tagline "Work with an analyst who already knows the deal."

Three kinds of output anchor the product's description. According to the listing, Rogo generates institutional-grade decks, produces financial models, and carries out research on companies and markets. Each of these is spelled out in more detail.

On the presentation side, Rogo builds pitch books, investment committee memos, CIMs (confidential information memorandums), valuation packs and industry overviews, along with other materials ready to go in front of clients.

On the modeling side, Rogo develops financial models. It generates DCFs (discounted cash flow models), LBOs (leveraged buyout models), merger models and operating models. It also produces trading comps and transaction comps, the two sets of comparable-company and comparable-deal analyses, and it generates forecasts.

The research function covers companies and industries. Rogo analyzes markets, competitive landscapes, business models and key trends, and this analysis is meant to support investment and advisory work.